Three points need confirming before a company's representative is deposed: which topics were designated, who was produced, and how far the testimony binds. They matter because a 30(b)(6) deposition, or its state equivalent, has its own rules on designating topics, binding the entity, and separating personal from corporate knowledge. In the litigation-legal plugin of Anthropic's claude-for-legal repository, the `deposition-prep` skill directs Claude to research the applicable procedure and make these confirmations for the corporate representative posture.